Strict tool use applies to the inputs that Claude produces when it calls a tool. On Claude Platform, a developer specifies a schema for each tool, and strict tool use enforces that Claude's tool inputs comply with that JSON Schema. For a tool that adds two numbers, for example, the enforcement covers the input that Claude supplies in its call to the tool, held to the schema the developer specified.